Last month Ingrid, who administers tools for a game studio, saved a list of teammates' asks for more Claude spending. Working through it now, she gets a 404 on one entry whether she grants it or turns it down, although she copied the ID carefully. The teammate in question has since left the studio's organization.

In the Claude Enterprise Admin API (public beta, Enterprise plans with usage credits enabled), the `/approve` and `/deny` endpoints under `POST /v1/organizations/spend_limit_increase_requests/{spend_limit_increase_request_id}` both return 404 in two cases: the request is not found in the organization, or the requester is no longer a member of it. Ingrid can avoid the second case by pulling a fresh list from `GET /v1/organizations/spend_limit_increase_requests`, which excludes requests from people who are no longer members.